**`permission_suggestions` in `PermissionRequest` hook input**

`permission_suggestions` is an optional array in the input of a Claude Code `PermissionRequest` hook. It contains the permission updates that Claude Code suggests for the request, such as adding an allow rule or changing the permission mode. For a Bash call running `rm -rf node_modules`, an entry looks like this:

```json
{
  "type": "addRules",
  "rules": [{ "toolName": "Bash", "ruleContent": "rm -rf node_modules" }],
  "behavior": "allow",
  "destination": "localSettings"
}
```